**`data/`: contents and safeguards**

`data/` is the secrets directory in a Docker Compose deployment of a Claude Enterprise MCP tunnel. It contains the TLS key and the connect token, plus the certificate authority (CA) key unless you use your own server certificate. Four measures apply:

- Use your file-permission and encryption-at-rest controls on it.
- Regard access to Docker as root access.
- Keep an encrypted backup.
- Renew that backup after every new CA or token.